**Official-looking marketplace names are blocked at add time**

A plugin marketplace can't be added to Claude Code under a name that passes itself off as one of Anthropic's official marketplaces. The refusal covers any impersonating name, and it happens when you try to add the marketplace. The text you'll see is `Marketplace name impersonates an official Anthropic/Claude marketplace`, and the command that reports it is `claude plugin marketplace add`.